**When a long Claude Code conversation nears its summarization point**

As a Claude Code conversation gets long, it approaches the point where older history is summarized to make room. That threshold is the session's auto-compact window. Developers may take the notice they see for a plan or spend limit, but no usage limit is involved, and the right response is to use fewer tokens by keeping the context small. The notice in question is the context or auto-compact warning.